**When another message keeps getting the same auto mode denial**

Sending a new message won't clear a Claude Code auto mode denial that was caused by conversation length, because the server's check keeps failing as long as the conversation stays that long. Running `/compact` at the prompt shortens it. Re-enabling auto-compact, in case you disabled it, lets Claude Code handle the compaction itself in the future. You can identify this case by a `gave no verdict` denial whose parenthetical reads `(the conversation is too long for the check)`.